A newly hired web developer at a county office opens Claude Desktop and hunts for a store where he can browse add-ons from anyone on the internet. He clicks around for ten minutes, finds nothing of the kind, and assumes his installation is broken.

Nothing is wrong with it. Claude for Government does not include a public plugin marketplace. Plugins, the packages that add skills, slash commands, sub-agents, or hooks to Claude in a single step, are added for the organization by its administrators. In Claude Desktop for Claude for Government, he finds them by going to **Plugins** in the sidebar, where a list shows what the administrators have made available to him. If he expects a particular plugin and it is missing, the person to ask is his organization's owner.